Before an MCP client identified by a URL can call an MCP server with an access token, the user approves a consent page showing the client's `client_name`, and an authorization code arrives through the `redirect_uri`. The code-for-token exchange reuses the URL from the authorization request, for example `client_id=https://app.example.com/oauth/metadata.json`. These steps happen only after the authorization server has validated the JSON at that URL. They form the success path for Client ID Metadata Documents in the Model Context Protocol (MCP) proposal SEP-991, created 2025-07-07.